**Q: When I add a member to a Workspace with the Claude API, I assumed `workspace_id` goes in the JSON next to the user ID. Is that right?**

No, it goes in the URL. The Create Workspace Member endpoint of the Claude API takes `workspace_id` as a path parameter, a string that holds the ID of the target Workspace. The route is `POST /v1/organizations/workspaces/{workspace_id}/members`, so a Workspace with the ID `wrkspc_01AbCdEfGhJkLmNpQrStUvWx` gives this path:

```
/v1/organizations/workspaces/wrkspc_01AbCdEfGhJkLmNpQrStUvWx/members
```

The request body has only two parameters, `user_id` and `workspace_role`. You will see `workspace_id` in JSON in the response, because the returned `WorkspaceMember` object includes it as a field.